# Casebook: matching eight projects to Voyage AI models

Each project below needs embeddings, the numeric vectors that make semantic search possible, to supply context to Claude. Anthropic has no embedding model, and these teams chose Voyage AI as their provider.

**General content**

1. A research tool searches mixed-topic articles, and result quality outranks everything else. The best-quality general-purpose model is `voyage-4-large`.
2. A search-as-you-type box must respond fast on a tight budget. `voyage-4-lite` has the lowest latency and cost.
3. A company wiki needs good results without a strong push toward either extreme. `voyage-4` offers balanced performance.

**Specialized content**

4. A coding agent looks up functions in a repository. `voyage-code-4` targets code retrieval and agentic coding.
5. An analyst's assistant reads earnings reports. Finance-related tasks have `voyage-finance-2`.
6. A paralegal tool searches court opinions. Legal tasks have `voyage-law-2`.
7. A training library mixes written guides, screenshots and recorded demos. `voyage-multimodal-3.5` covers text, images and video.
8. A manual search needs retrieval at both the chunk level and the document level. `voyage-context-4` is the model for that.

The first three cases turn on a trade-off between quality and efficiency, while the last five turn on the kind of material or the kind of retrieval.

One further rule applies to retrieval with Voyage AI embeddings. The `input_type` parameter should state the text's role, `"query"` for what the user asks and `"document"` for what is searched. Leaving it out or setting it to `None` gives up a label that can improve retrieval quality.